**What gets pulled out of the letter in the first pass of `/demand-received`?**

Step 1 of the `/demand-received` skill, part of the litigation-legal plugin in Anthropic's claude-for-legal repository, has Claude read the demand and extract ten items. They begin with the sender (entity, signer, and counsel if an outside firm signed), the recipient entity or person at the company, the delivery method, and the date received versus the date signed. Next come the demand type, the specific asks and their deadlines, the facts alleged, and the legal basis, meaning the statutes, contract provisions and theories cited. The last two are the threats, or what the sender says it will do without compliance, and the settlement-communication framing.